**Q: My understanding is that Anthropic's stakeholder-update skill treats the board as its own audience, separate from executives. Is that right?**

Yes. The skill, part of Anthropic's Product Management plugin, defines five audiences, and the board and executives are two of them. Board updates are metrics-driven, strategic, risk-focused and very concise. Updates for executives or leadership are high-level, outcome-focused, strategically framed and brief. The other three audiences are the engineering team, which gets technical detail, implementation context, blockers and decisions needed; cross-functional partners, who get context-appropriate detail focused on shared goals and dependencies; and customers or other external readers, who get a benefits-focused update with clear timelines and no internal jargon. Claude is instructed to ask which of these the update is for.